The guide named "Offer Enterprise Frontier Safeguards on Amazon Bedrock" serves companies that want to provide Enterprise Frontier Safeguards (EFS) to their own customers. Such a company follows it in place of the page titled "Enterprise Frontier Safeguards on Amazon Bedrock", which covers using EFS on Bedrock and points to AWS's setup guide. EFS on Bedrock is in beta.